### Paging through long search results in the Python Agent SDK

A regular-expression search with many hits can be read one page at a time. The Python Agent SDK's `Grep` tool first drops as many lines or entries as `offset` specifies, then keeps as many as `head_limit` allows. The input below skips 50 and returns up to 50 more. Finding `appliedLimit` in the output means that the limit actually cut the result, while `appliedOffset` shows up when an offset was applied.

```python
{
    "pattern": "TODO",
    "output_mode": "content",
    "offset": 50,
    "head_limit": 50,
}
```